**I interrupted a budget-paused session and nothing happened**

*So my Claude Managed Agents session was sitting at its spending cap, and I sent `user.interrupt`. No error came back, but I can't see it in the event list and the state looks identical. Did it get lost?*

It was ignored on purpose. When a session is paused at its budget, meaning all of its threads are paused at the cap, the platform accepts a `user.interrupt` and then does nothing with it. The event is never persisted, so it won't appear when you list events with `GET /v1/sessions/{id}/events`, and the session's state stays as it was.

The lack of an error therefore doesn't indicate any effect. To continue the work, raise the session's budget or remove it.